**Domain verification for the Compliance API Activity Feed**

Domain verification determines whose account-level activities the Compliance API Activity Feed records. Since November 13, 2026, the feed records activities such as sign-outs and account deletions only for members whose email address is on a domain that the parent organization has verified. To record them for members on other domains, the organization verifies those domains. Verifying a domain can affect SSO.